Setting up storage for a tutoring app built on Claude, a developer sees a Terraform variable asking for an organization id and reaches for the one from AWS Organizations. He also wants to call the bucket `Tutor_Logs`. Both choices are wrong for the Enterprise Frontier Safeguards (EFS) bucket Terraform file.

`organization_id` means the Anthropic organization id. It has to be copied exactly from the Claude Console, or as it was given to him, because Anthropic cannot use the IAM roles if the value differs.

`bucket_name` accepts 3 to 63 characters drawn from lower-case letters, digits and hyphens, and both its first and last character must be a letter or digit. A name like `tutor-logs` has the right shape. If he entered a name in the Console, he uses that one; if another company registers the bucket for him, he uses the name he gave that company.